"Why can't my app just ask the server about itself?" Tomás is building a desktop research assistant that speaks the Model Context Protocol (MCP). He planned to call the `server/discover` RPC, MCP's live in-protocol discovery call, to find remote servers for new users. On first launch, though, the app has no address to send the call to.

SEP-2127, the proposal created on 2026-01-21, describes this gap as its motivation. Runtime mechanisms such as `server/discover` become available only after a client already knows where to connect. Clients therefore need an out-of-band way to discover remote servers before choosing or opening a transport.

MCP Server Cards supply that. They are structured metadata documents that give static server information with no connection required. Tomás's app can read a Server Card first to learn where to connect, and call `server/discover` once the endpoint is known and reachable.